The initiating-coverage report template in Anthropic's anthropics/financial-services repository has four placement guidelines for figures. Figures are numbered in the order in which they appear in the report. Figure 1 is typically the stock price chart or the revenue growth trajectory on Page 1. Every figure's caption sits directly below the visual. The source line is set in a smaller font, italicized, at the very bottom of the figure.